**Q: Is there anyone who shouldn't turn off `bootstrapEnabled` to ride out a bootstrap outage in Claude Desktop?**

Yes, two groups of Enterprise Admin Console users should wait for the outage to end. The workaround sets `bootstrapEnabled` to `false`, so that Claude Desktop uses the device profile's settings instead of the bootstrap response.

The first group is organizations that use the console under HIPAA, because the workaround turns off the app's HIPAA restrictions.

The second group is organizations that rely on the Claude Code settings in the console's JSON, such as hooks and restrictions. While `bootstrapEnabled` is `false`, those settings don't apply in Claude Desktop, and copying the JSON into the profile doesn't change that.